**Our Go service lets callers attach arbitrary key-value pairs, and I planned to forward them to the Claude API with `SetExtraFields`. Any catch?**

A serious one: for security reasons, `SetExtraFields` should receive trusted data only. Request structs in the Anthropic Go SDK expose `.SetExtraFields(map[string]any)` to put non-conforming fields into the request body, and any extra key that matches a struct field overwrites that field. A caller-supplied key could therefore replace a value your code set. The method suits overrides that you control, for example sending a float where the API specifies an int:

```go
p.SetExtraFields(map[string]any{
	"x": 0.01, // float instead of int
})
```

Here `p` stands for any request struct, and `"x"` is a placeholder key.